**Q: Our MCP tunnel's certificate option change meets the conditions for removing the old install early. It has added hosts, though. What goes first?**

The hosts go first. In Claude Enterprise, early removal has two parts in a fixed order: remove any added hosts that belong to the first install, then remove the first install itself, using its own name and directory.

This path applies only when the second install needs a certificate authority (CA) not yet on the tunnel, another install uses the tunnel's second CA, and nothing except added hosts shares the first install's CA. Keep track of the hosts you remove, because they're added back from the second install after it passes the setup page's tool call test.